A cycling-commute app compares the temperature at home and at the office, so two readings often go back to Claude Opus 5.6 together. The developer has been labeling them with homemade sequence numbers and wonders which role the message should have.

The Messages API already supplies the link. Each call arrives as a `tool_use` block with a unique `id`. Each answer returns as a `tool_result` block whose `tool_use_id` repeats that `id`, and the block travels in a message with role `user`. For a call whose `id` is `toolu_01A09q90qw90lq917835lq9`:

```json
{
  "role": "user",
  "content": [
    {
      "type": "tool_result",
      "tool_use_id": "toolu_01A09q90qw90lq917835lq9",
      "content": "15 degrees"
    }
  ]
}
```

The second reading becomes a second `tool_result` in the same `content` array, carrying the other call's `id`. Directly before this message goes an `assistant` message with the response's `content`, unchanged.